While testing a recipe assistant, a developer writes a handler for a rejection she expects and then never sees it fire. Her code runs in a Claude Managed Agents cloud sandbox with `limited` networking (beta, header `managed-agents-2026-04-01`) and retries Messages API requests with a fallback credit. She anticipated a 400 error containing `cannot be redeemed from a sandbox with restricted network access; retry without it`.

Her retries use best-effort mode, and that accounts for the silence. In best-effort mode the Claude API does not return this 400 fallback credit error. The effect appears in cost instead: a retry without an appended assistant message runs at the normal price. The fix for a request that can't redeem its fallback credit from a `limited` sandbox is to move the call out of the sandbox.